**The flashcards skill leaves study discipline to the student**

The flashcards skill (`/law-student:flashcards`) in the law-student plugin of Anthropic's claude-for-legal repository does not enforce study discipline. It schedules a next review date for each card, but it only shows what is due. The skill warns that missed review days compound, and it leaves the choice with the student: "You decide whether to drill."